The `.env` file is optional for the Rust MCP (Model Context Protocol) client built in the tutorial from docs version 2026-07-28. The client loads it when the file exists, which is how a stored `ANTHROPIC_API_KEY` reaches the program. Exporting `ANTHROPIC_API_KEY` in the shell before running the client works as well. Whichever route is used, the Anthropic API key has to be kept secure.